**Q: I just installed the employment-legal plugin from Anthropic's claude-for-legal repo. What is this cold-start thing I'm supposed to run?**

`cold-start-interview` is the setup skill of the `employment-legal` plugin in the GitHub repository anthropics/claude-for-legal. It asks which states and countries you have employees in, reads seed documents (your handbook and three termination memos), and builds a jurisdiction-aware escalation table from what it learns.

```
/employment-legal:cold-start-interview
```

The skill lists three occasions for using it: a fresh install, a configuration file (CLAUDE.md) that still contains `[PLACEHOLDER]` markers, and a deliberate re-run with `--redo` or `--check-integrations`. Since you have just installed the plugin, the first case applies to you.